**Supplying the settings an MCPB server asks for**

A Claude Code user has two ways to fill in the values that a plugin's packaged MCP server (an MCPB bundle) declares under `user_config`. If the plugin came from a marketplace, open `/plugin`, go to the **Installed** tab, pick the plugin and choose **Configure**. Alternatively, provide the values while installing. That approach applies only when the bundle sits inside the plugin, and it needs v2.1.285 or a newer Claude Code. Add this flag to `claude plugin install`:

```text
--config <server>.<key>=<value>
```